Overrides in `agent_with_overrides` never merge with the agent's configuration. In Claude Managed Agents (beta), this object adjusts an agent for one session, and each value it supplies takes the place of the agent's value in full. The `tools` field shows the risk most clearly: an override containing one new tool produces a session with that one tool, and the agent's other tools are absent. The override has to name every tool the session should have, the existing ones included.